Until March 13, 2026, Claude Code users had to rely on extra usage to get a 1M context window with Claude Opus 4.6. That requirement ended for subscribers on three plans, Max, Team, and Enterprise, who received the larger window by default from that date. The release that made the switch was Claude Code 2.1.75. Running `claude --version` shows whether an installation is at that version or later.